Twenty tools with names starting in `get_` and four with other prefixes make up a set of 24 in one Claude marketplace listing. Of the four exceptions, one begins with `add_` (`add_contract_comment`), two begin with `create_` (`create_contract_approvals` and `create_legal_intake`), and one begins with `delete_` (`delete_legal_intake`). This tool set belongs to SpotDraft, the plugin for working with SpotDraft contracts inside Claude.